**Auto mode in Claude Code: four changes from October 2026**

Auto mode is a Claude Code permission mode in which a safety classifier checks tool calls. The classifier exists in a client-side form and a server-side form, and the October 2026 releases treated them separately.

*The client-side classifier.* Version 2.1.302 (October 16, 2026) introduced the environment variable `CLAUDE_CODE_AUTO_MODE_MODEL`, which picks the model this classifier uses. Its reach stops there: the model behind server-side auto mode stays the same whatever the variable says.

*The server-side classifier.* Before 2.1.302, a conversation too long for the safety check had every checked tool call denied. That release made Claude Code compact such a conversation instead.

*The starting mode.* The same release changed how `claude -p` and Agent SDK sessions begin when no permission mode is set. On third-party providers, with telemetry off, or on a fresh install, they began starting in `default` mode. A `claude -p` run that should stay in auto mode under those conditions asks for it explicitly:

```bash
claude -p --permission-mode auto "Fix the failing tests"
```

*Seeing the decisions.* One day earlier, version 2.1.301 (October 15, 2026) extended the OpenTelemetry `tool_decision` event with `classifier_verdict` and `permission_mode`. These two fields separate a decision made by the auto mode classifier from one made by a permission rule. A third field, `classifier_category`, names the built-in rule that a classifier block matched, and it appears only when `OTEL_LOG_TOOL_DETAILS=1`.